**Q: One API call, one model's price list. That has always been my assumption. Does it still hold once server-side fallback is on?**

Not always. Server-side fallback, in beta on the Claude API and on Claude Models on Google Cloud (Anthropic managed), has the API retry a refused request on another model. The feature adds no charge of its own, but every attempt is billed at the prices of the model that ran it.

Take a request where the first model writes some output, declines partway through, and a fallback model then answers. Both attempts are billed: the partial attempt at the first model's rates and the answer at the fallback model's rates. A single request therefore carries two models' prices, and `usage.iterations` shows which tokens went to which model.